Every command finished, but Omar, a QA engineer, does not trust a quiet terminal. He wants evidence that the automated error summary really reached his tracker. The `CLAUDE.md` of the Sentry triage quickstart for Claude Managed Agents (`anthropics/claude-quickstarts`) gives Claude three things to check. First, read the `credential: validation status` line printed by setup, which runs as `./agents/setup.sh --org <slug> --project <slug>`. Second, read any `session.error` from the run started with `uv run python run_now.py`. Third, inspect the downloaded report, `TRIAGE_REPORT.md`. The first two checks matter because a validation status of `invalid`, or a first run that fails with `mcp_authentication_failed_error`, means the Sentry organization is rejecting the user-bound MCP OAuth token. Omar can make the same three checks himself.